**Anything the API injects into a prompt shows up as input tokens, so the wait tool's instructions must too. Correct?**

Not in this case. The wait tool (`wait_20261101`) is the tool that lets Claude wait for the result of an async tool call on the Claude API. While it's in `tools`, the API might add a short paragraph to the system prompt. That paragraph is left out of the input token count. It does take up part of the context window, so allow for it if your conversations run close to the limit.

Keep it separate from the text that the API adds to running results and late results of async calls, which does count toward input tokens. You don't write or parse either kind of text.